**What governs workspace permissions on Claude Platform on AWS? I need to block one team from another team's Skills.**

AWS IAM governs them. On Claude Platform on AWS, your cloud provider's IAM controls access to workspaces, and an IAM policy can name a specific workspace to grant or deny access to it.

That control extends to custom Agent Skills, the bundles of instructions, scripts and resources that you upload, because they are accessible across their whole workspace and aren't scoped to a user, conversation or session. Put each team's Skills in a separate workspace, then use IAM policies that name those workspaces to allow the right team and deny the other. Review how access works on this platform before you rely on workspaces for the separation.